**Q: I'm weighing a dev container, my own container, or a full VM for Claude Code. How do they actually differ?**

The differences are in scope, Docker dependency, and effort:

| Approach | What is isolated | Requires Docker | Setup effort |
| :- | :- | :- | :- |
| Dev container | Full development environment | Yes | Medium |
| Custom container | Full development environment | Yes | Medium to high |
| Virtual machine | Full operating system | No | High |

Your own container or VM puts the whole Claude Code process inside the isolation boundary. File tools, MCP servers, and hooks are therefore restricted along with shell commands, unlike with the built-in sandboxed Bash tool, which leaves them running directly on the host.